Omar is mapping which Model Context Protocol community groups to follow. His agent platform cares about two things: marking how far a tool can be trusted, and filtering tools using metadata attached to skills. He doesn't want to miss a conversation happening in a neighbouring group.

The MCP Tool Annotations Interest Group names two related groups that match his concerns. The first is the Security IG (Interest Group): trust and sensitivity annotations, proposed in SEP-1913, span the interests of both groups. The second is the Skills Over MCP WG (Working Group), related because skill-level metadata may interact with tool annotations for discovery and filtering. For trust labels, Omar should watch the Tool Annotations group together with the Security IG; for skill-based filtering, he should pair it with the Skills Over MCP WG.